Rafael runs a small print studio and has a fixed poster layout. He assumes that scattering some random dots over it would count as art made by code. Anthropic's algorithmic-art skill, a set of instructions for Claude in the anthropics/skills repository, takes a different position in three of its principles.

Under "pure generative art," the skill says the aim is making "LIVING ALGORITHMS, not static images with randomness." Rafael's poster with added dots is the kind of thing that principle rules out. Under "process over product," beauty emerges from the algorithm's execution, and each run is unique. Under "parametric expression," ideas communicate through mathematical relationships, forces and behaviors rather than static composition.

The skill tells Claude to build these ideas into the algorithmic philosophy, the written manifesto it produces before coding the piece in p5.js.